A bookkeeping service calls the Messages API to produce monthly workbooks for clients. Its developer pastes several pages of spreadsheet guidance into every prompt and would like Claude to pick up that know-how when it is needed.

Agent Skills are meant for this. A Skill is a reusable package of instructions, metadata and optional resources that loads on demand, and Anthropic provides a pre-built Excel Skill (`xlsx`) for creating spreadsheets and reports with charts. Using a Skill with the Messages API takes two things. First, the request lists each Skill in `container.skills`, giving its `type` and its `skill_id`. Second, the request includes the code execution tool. That tool is needed because Skills run in its container, so the developer should send both parts together.